**Questions and Answers on the Claude Enterprise Plugins API**

*What did Anthropic announce?*
Anthropic announced that the Plugins API is generally available. The changelog entry summarized it this way: "Claude Enterprise admins can now manage their organization's plugins from their own tools and release pipelines with the generally available Plugins API."

*Does general availability mean any Claude customer can use it?*
Availability carries a condition. Anthropic states that the Plugins API is available to eligible Claude Enterprise organizations.

*Who is it meant for?*
The API serves the admins of a Claude Enterprise organization, and the announcement was categorized for IT and admins.

*What is the first step?*
Getting started requires an Enterprise Admin API key. Anthropic directs admins to have the organization's primary owner create it.

*Where is that key created?*
The primary owner creates it under Organization settings > API.

*How might a release pipeline use the API?*
Anthropic gives one example. A pipeline can upload a new version of a plugin. If something then breaks, the pipeline can switch members back to the version they had before the upload.

*Does that example cover both releasing and reverting?*
Yes. In Anthropic's scenario the same release pipeline handles both actions through the Plugins API: sending up the new plugin version and, on the condition that something breaks, moving members back to their earlier version.